An application that forces a tool call or a particular output format on its normal turns has to strip those settings before asking Claude for a summary. A summarization call has no use for them, and the Claude API refuses a request that includes them. Remove any `tool_choice` of type `any` or `tool`, `output_config.format` (Ruby: `output_config.format_`), and `stop_sequences`. Remove `context_management` too, as it cannot appear on the same request. These exclusions apply whenever the request carries `"compaction": {"type": "summarize"}`, the on-demand compaction beta under `compact-2026-09-04`.